The Kajabi connector for Claude lists five tools that concern products and offers: `create_course`, `create_coaching`, `create_coaching_session`, `create_download` and `create_offer`. They fit the connector's stated abilities of building courses and coaching products and managing offers inside Kajabi, where Claude works on a creator's business directly.